**Test plan for a client that wraps the workspace rate limit endpoints**

The client under test calls two Admin API endpoints of the Claude Rate Limits API. It lists limits at `/v1/organizations/workspaces/{workspace_id}/rate_limits`. It changes them with `POST /v1/organizations/workspaces/{workspace_id}/rate_limits/{rate_limit_id}`, which sets and clears overrides (workspace values that replace the organization's) for one rate limit group per request. The write cases cannot run on Claude Platform on AWS, where setting workspace limits is unavailable.

**Body construction**

1. The builder refuses an empty `limits` array, since the body needs one or more `{type, value}` entries.
2. The builder refuses two entries for `requests_per_minute`, since each entry must name a different limiter type.
3. Changes to two groups produce two requests.

**Meaning of `value`**

4. An integer such as `1500` stores an override for that limiter type.
5. Zero is an accepted integer and also stores an override. The client must not convert it to `null`.
6. `null` removes the override, and the workspace inherits the organization's value again.

**Response handling**

7. The parser reads a single `workspace_rate_limit` entry, shaped like one item of the list endpoint's `data`.
8. A cleared limiter type is absent from the returned `limits`.
9. After the last override on a group is cleared, `limits` is empty and the client reports success.
10. Assertions about a change use the update response. A list call made immediately afterward may not show the change yet, so no test depends on it.

**List parameter**

11. Leaving out `include_inherited` behaves like `false`, its default, and returns overrides only.
12. A value that is not a boolean produces a 400 error, which the client passes to its caller.